**Support tickets reach me with an email address, but the Claude Enterprise admin calls all want a `user_...` ID. How do I translate one to the other in Python?**

Filter the Admin API's member list by `email` and read the `id` from what comes back. Put an Enterprise Admin API key with the `read:members` scope in `ANTHROPIC_API_KEY`, then run:

```python
import anthropic

client = anthropic.Anthropic()

for user in client.organization.users.list(email="jane@example.com"):
    print(user.id, user.email, user.role)
```

The address in the ticket doesn't have to be typed exactly as stored. Matching is case-insensitive, and common variants of one address count as the same, so `jane+hiring@example.com` matches `jane@example.com`. Behind the SDK call is `GET /v1/organizations/users`.